The `uninstall` skill in the Legal Builder Hub plugin, part of Anthropic's claude-for-legal repository, requires confirmation before any files are removed. Claude is instructed to show the user every path that will be deleted for the community skill being uninstalled. It may go ahead only after the user gives an explicit `yes`.